**Q: Our research group would like to use Claude through the API, but money is tight. Does Anthropic offer anything for researchers?**

Yes. Anthropic runs the AI for Science program, which gives researchers free API credits.

One lab featured through the program appears in the Claude Academy course AI Fluency for Scientists (beta). That university lab had to choose which genes to test in a screen for primary cilia, the antenna-like structures on cells. It gave Claude the target and asked what should be studied, with Claude working from a map of how molecules relate to each other. At the time of Anthropic's write-up, the lab was still testing whether Claude's picks beat its usual spreadsheet.